**Q: Exact list of data in a claude.ai Security posture attestation, apart from the free text?**

An attestation records your organization's standing on a security control, and everything besides its written comment is called the fields. They include:

- The control being attested
- The value, which is Completed, Accepted risk, or Failed
- The time the attestation was made, plus an end date if it has one
- The account of the person who attested

In some cases one more item is stored: a copy of the current value of an automatic or information-only control. That copy is taken at the moment the person attests.